In the Claude for Manufacturing plugin, `supplier-quote-request` is the skill that prepares a request-for-quote (RFQ) package for suppliers. If ITAR or export-controlled data is in scope, the skill applies a blocking gate, and it applies that gate before the package is assembled. Claude is told not to assess whether any supplier is eligible to receive such data. It routes the matter to its owner at the plant instead. The gate blocks rather than warns.